Exporting an access token does not guarantee that a membership script will send it. If the shell still holds an API key as well, the Claude SDK and the `ant` CLI choose the key over the token. For Claude Admin API calls that invite people or add, change or remove members, a Claude Console administrator therefore does two things: puts the token in `ANTHROPIC_AUTH_TOKEN` and clears `ANTHROPIC_API_KEY`. An administrator of a Claude Enterprise organization takes a different route and follows the User management samples.